# What a Claude Code cloud scheduled task is and whom it acts as

A cloud scheduled task in Claude Code, formerly called a routine, is a saved configuration that runs automatically: a prompt, one or more repositories, and a set of connectors. The feature is available on Pro, Max, Ultra, Team, and Enterprise plans. It is in research preview on all of them, Enterprise included, so its behavior, limits, and API surface may change.

Three places can create a task: the web at claude.ai/code/routines, the Desktop app, and the CLI with `/schedule`. They share one set of tasks, so something saved from the CLI also appears on the web and in the Desktop app.

A run is a full Claude Code cloud session that proceeds autonomously. It executes shell commands, calls the connectors included in the task, and uses skills, among them the skills committed to the cloned repository. For a task in a project, check which threads load those skills. Creating the task involves no choice of permission mode, although there are cases in which a run stops and waits for you.

Three settings determine a task's reach:

- the repositories selected for it
- the network access and variables of its cloud environment
- the connectors included in it

Each one should be narrowed to what the task needs.

The owner of a task is your individual claude.ai account, and every run draws on that account's usage and limits. Work done through your connected GitHub identity or your connectors appears under your name. A commit or pull request carries your GitHub user, while a Slack message, a Linear ticket, or another connector action goes out through the account you linked for that service.